**Every cell in my LBO sensitivity table shows the same IRR. What's going on?**

According to Anthropic's lbo-model skill (model-builder plugin, financial-services repository), identical values across a sensitivity table mean the formula isn't varying with the inputs. The fix is to check the cell references and use mixed references, such as `$A5` for the row input and `B$4` for the column input.

The skill's verification checklist sets three tests for the data cells. Each must hold a formula, not a hardcoded number. Each must show a different value. And the values must move in the expected direction: a higher exit multiple, for example, should give a higher IRR.